A parking-garage operator's signage tool calls Claude through a small curl script. Its maintainer no longer wants to use an API key there, since he already logs in with the `ant` CLI, and he plans to drop the login's token into the spot where the key sat.

That swap alone is not enough. An `ant` login produces an OAuth token, and the Claude API takes OAuth tokens on `Authorization: Bearer`, not on `x-api-key:`. The header itself must be rewritten, in curl and in httpx alike:

```sh
curl https://api.anthropic.com/v1/messages \
  -H "Authorization: Bearer $(ant auth print-credentials --access-token)" \
  -H "anthropic-version: 2026-10-21" \
  -H "content-type: application/json" \
  -d '{"model": "claude-opus-5-6", "max_tokens": 1024, "messages": [{"role": "user", "content": "Hello"}]}'
```

This matches the documented call to `/v1/messages`, which sends the version and content-type headers and no OAuth beta header. Should a raw call answer 401, try adding `anthropic-beta: oauth-2025-04-20`.